An aquarium's animal-care system has Claude Opus 5 fill in feeding records that follow a fixed JSON layout, where blank-allowed fields carry `nullable`. The code saves each result unchecked. It also pulls water readings from a remote tool server.

Four steps prepare this system for Claude Opus 5.6:

* Remove nonstandard schema keywords, such as `nullable`, from output schemas and strict tools.
* With structured outputs or strict tools, handle output that fails the schema instead of saving it blindly.
* If the tool server is reached through the MCP connector, pin the MCP tool lists (beta).
* Rename any MCP server that the API rejects.

The list holds for code that starts on Claude Opus 5.5, 5, 4.8, 4.7, 4.6, 4.5, or 4.1, or on Claude Sonnet 5.5 or 5. Edits to `tools` should go into new conversations.